**`stream.get_final_message()` and fallback detection**

`stream.get_final_message()` in the Anthropic Python SDK returns the final message of a stream, and its `usage.iterations` is the definitive way to learn whether a fallback model served the turn. This applies to server-side fallback, the beta feature (Claude API and Claude Platform on AWS) that retries classifier-blocked Claude Fable 5 turns on Claude Opus 4.8.

```python
final = stream.get_final_message()
iters = getattr(final.usage, "iterations", None) or []
served = any(
    (i.get("type") if isinstance(i, dict) else getattr(i, "type", None))
    == "fallback_message"
    for i in iters
)
```

In-stream events are insufficient alone, since a stream served directly by the fallback model emits no fallback event.